The funding-digest skill of the partner-built S&P Global plugin (anthropics/financial-services) notes that brand names usually resolve in S&P Global, but some don't and need the legal entity name instead. It describes a common pattern of "[Brand] AI" mapping to "[Legal Name], Inc." and gives three examples: Together AI is "Together Computer, Inc.", Character.ai is "Character Technologies, Inc." and Runway ML is "Runway AI, Inc." Known mismatches are collected in the alias table in `references/sector-seeds.md`.